The Ableton Knowledge plugin, which lets users ask Claude about Ableton products, provides five tools in addition to its four manual-search tools. Its Claude marketplace listing gives them in this order:

```
search_release_notes
search_knowledge_base
search_videos
search_transcripts
get_ableton_knowledge_info
```

Four of the five names begin with `search_`, and the last begins with `get_`.